Four kinds of Consilio record each have a search tool named for them when Claude works with Consilio data: matters, workspaces, documents and tickets. The corresponding tool names are `searchMatters`, `searchWorkspaces`, `searchDocuments` and `searchTickets`. Together these make up the tool list of Aurora, the read-only Consilio connector that appears in the Claude marketplace.